Having rewritten his plan around a single tissue type, a staff scientist wants to know whether he has now struck the right balance between commitment and openness. The Parameter Fixation Strategy skill in Anthropic's bio-research plugin gives four marks of a well-constrained research project.

There is one clear fixed parameter, a defining choice that stays put, with a good rationale behind it. Multiple paths exist within that constraint. The scientist is energized by the focused challenge. If one approach fails, alternatives exist.

He can test his plan by stating why the tissue is the thing to keep, listing several questions or methods that fit inside it, and naming a fallback. The skill aims for this middle position because it holds that too many fixed parameters create brittleness and too few cause paralysis.